Two users chatting with the same Python service have two conversations, and a refusal in one should redirect only that one. The Claude SDK's client-side fallback middleware (beta) tracks this through one state object per conversation, which remembers the model that stepped in so later turns skip the one that refused. Each object has to go along with all of its conversation's requests. The class is `BetaFallbackState`.

```python
from anthropic import Anthropic, BetaFallbackState, BetaRefusalFallbackMiddleware

client = Anthropic(
    middleware=[BetaRefusalFallbackMiddleware([{"model": "claude-opus-4-8"}])],
)
first_chat = BetaFallbackState()
second_chat = BetaFallbackState()

def ask(state, messages):
    with state:
        return client.beta.messages.create(
            model="claude-opus-5-5", max_tokens=1024, messages=messages
        )
```